Deleting works, and removing a channel needs no prior step of turning Claude off, yet anything sent by `POST` fails, including a request whose only effect is to clear a value. That combination is how the Claude Tag API, a beta for Claude Enterprise organizations only, treats an organization whose compliance configuration is restricted; zero data retention is an example. Each refused `POST` returns status `403` with the error code `compliance_configuration_restricted`. Ask the Anthropic account team what your organization can change.